A developer who wants to review everything that passed between an application and an agent during a session, including user turns, tool results and status updates, can retrieve the complete record. The live stream is not the only way to see those messages, because the service itself stores them. This retained record is the event history in Claude Managed Agents, Anthropic's beta agent harness, and all of it can be fetched.